With twenty browser tabs open on ClinicalTrials.gov, a feasibility analyst copies inclusion and exclusion rules into a spreadsheet one study at a time. The team's protocol draft is waiting on her summary.

Claude's Clinical Trials connector removes much of that copying. The connector searches ClinicalTrials.gov, and Claude can read each trial's full eligibility criteria there. It is a required part of the setup for drafting a clinical trial protocol with Claude, together with the sample Clinical Trial Protocol skill.

Once the connector is added and Claude has found similar trials, she can ask it to compare her team's eligibility criteria with theirs, show where her team's are stricter, and cite each trial's NCT number. A different connector, PubMed, covers published studies and is optional for this work.